**Archived tag key vs. archived value in Claude project tags: what can the Admin API still do with each?**

The restrictions in the project tags beta depend on which one was archived.

With an archived tag key, you can still remove its value from a project. You can't give a project a new value for that key, and you can't add values to the key's list.

With an archived value, you can't set it on a project that doesn't already have it.

Suppose a tag key named `region` is archived. You can clear `region` from a project through the Admin API, but changing that project to a different region isn't possible while the key is archived.